`application` is a parameter of the TRES GraphQL query `getStatelessWalletsPositions`, and it filters DeFi positions by protocol. Example values are "aave-v3", "verse", "lido", "merkl", "uniswap-v4", "sablier", "ethena", "stakewise", "quickswap", "steer", "yieldnest" and "morphoblue". The `tres-asset-balance-validation` skill in the TRES Finance plugin for Claude Code lists it as optional but recommended, yet warns that the query returns empty results without it and says to always specify it:

```graphql
getStatelessWalletsPositions(
  walletIdentifiers: ["0x..."],
  platform: ETHEREUM,
  application: "aave-v3"
)
```